The Claude for Word add-in does not run on Word 2016 or Word 2019 under a perpetual or volume license. It also does not run on Word on iPad or Word on Android. Among Microsoft 365 Word builds, anything older than Version 2205 on Windows or version 16.61 on Mac is unsupported. Word on the web is a supported version.